After a cleanup task wiped a folder he needed, Rafael wants Claude Code on his Linux machine to refuse recursive forced deletes while leaving ordinary single-file removals alone.

A Bash script used as a Claude Code `PreToolUse` hook, which runs before a tool call, handles this. Saved as `.claude/hooks/block-rm.sh`:

```bash
#!/bin/bash
COMMAND=$(jq -er '.tool_input.command // ""') || {
  echo '{"hookSpecificOutput": {"hookEventName": "PreToolUse", "permissionDecision": "deny", "permissionDecisionReason": "Hook could not read its input"}}'
  exit 0
}

if echo "$COMMAND" | grep -q 'rm -rf'; then
  jq -n '{
    hookSpecificOutput: {
      hookEventName: "PreToolUse",
      permissionDecision: "deny",
      permissionDecisionReason: "Destructive command blocked by hook"
    }
  }'
else
  exit 0
fi
```

`jq` pulls the command from stdin, `grep` looks for `rm -rf`, and `jq -n` prints the denial. Something like `rm file.txt` reaches `exit 0`, so no decision is made and normal permissions apply. Rafael needs `jq` on his `PATH` and an executable script.